# How to make a first request to the Compliance API activity feed

This procedure lists compliance activities from the Claude Compliance API with curl and checks whether more results remain.

**1. Put the key in the environment.** Store the compliance API key in a variable named `ANTHROPIC_COMPLIANCE_API_KEY`. The request reads it from there.

**2. Send the request.** The endpoint is `GET /v1/compliance/activities`:

```bash
curl https://api.anthropic.com/v1/compliance/activities \
    -H 'anthropic-version: 2026-10-21' \
    -H "Authorization: Bearer $ANTHROPIC_COMPLIANCE_API_KEY"
```

Two headers are set. `anthropic-version` carries the value `2026-10-21`. `Authorization` carries the word `Bearer` followed by the key, so the compliance key travels as a bearer token. The second header is wrapped in double quotes so that the shell substitutes the variable's value.

**3. Read the top level of the response.** The JSON body has four fields, and every one of them is optional:

| Field | Type |
|---|---|
| `data` | array of activity objects |
| `first_id` | string or null |
| `last_id` | string or null |
| `has_more` | boolean, default `false` |

The activities themselves are the elements of `data`. The other three fields sit beside that array, not inside it.

**4. Decide whether the listing is complete.** Use `has_more` for this decision. A page can hold fewer than `limit` activities while `has_more` is still `true`, so a short page does not mark the end of the feed. Keep paging until `has_more` is `false`.